The `jti` claim determines whether an identity JWT can be reused in Claude Platform's workload identity federation, where the SDK or `ant` CLI exchanges that JWT for an access token. By default, a JWT that has the claim is accepted once. GitHub Actions tokens have it. A workload using `ANTHROPIC_IDENTITY_TOKEN_FILE` therefore writes a fresh JWT to that file before each new process starts and before each refresh.